Priya has just taken over administration for a logistics company's Slack setup. Before she changes anything, she wants to see which outside websites Claude's sessions are allowed to reach, and which are shut off, under a set of access rules her predecessor configured.

In the beta Claude Tag organization API, such a set is a Bundle, and each rule that allows or blocks a host is a Bundle Domain. List Bundle Domains returns the hosts a Bundle allows or blocks, ordered newest first by `created_at`, so the most recently created rules appear at the top:

```
GET /v1/organizations/claude_tag/bundles/{bundle_id}/domains
```

To inspect one entry, Priya calls Get Bundle Domain with its identifier:

```
GET /v1/organizations/claude_tag/bundles/{bundle_id}/domains/{domain_id}
```

She needs these endpoints because Get Bundle, which returns the Bundle itself, does not include what the Bundle grants.